**Owner and Primary Owner: enabling features and integrations**

The Owner and Primary Owner roles on Claude Team and Enterprise plans control which features and integrations get enabled. They can enable native integrations, custom integrations, capabilities, public projects and project sharing. They can also turn on the new version of projects, which is in beta. Admins and Users lack permission for every one of these settings.